BrowseComp and DeepSearchQA are agentic search benchmarks covering multistep web research and complex information retrieval. Compared with basic search tools alone, one addition used 24 percent fewer input tokens on them and still raised performance by 11 percent on average. The addition was programmatic tool calling, which lets Claude invoke tools from code running in a code execution container.